**Q: I'm fairly new to Terraform. My skills and RBAC groups use the `anthropic_beta_` types in the Anthropic provider. How do I switch to the non-beta ones without losing them?**

A: Since version 0.4.0 of the Anthropic Terraform provider (2026-12-18), `anthropic_beta_skill`, `anthropic_beta_rbac_group` and `anthropic_beta_rbac_group_member` can switch to the type without `beta_` and keep the resource. There are three edits:

1. Change the type in the block and in its references.
2. Remove `betas` if the resource is a skill.
3. Add a `moved` block from the old address to the new one.

This needs Terraform 1.8 or later. Apply the move before any other change, because until then a plan that changes or destroys the resource shows values marked as sensitive. The beta types stay available.